**Writing the Kubernetes rollout steps for our gateway key. What could trip us up?**

Watch three things on a self-hosted Claude Managed Agents install that uses the `gateway` provider:

1. **Timing:** Put the key in the `cma-server-upstream` Secret before you run `helm install` or `helm upgrade`. A new server pod doesn't start while the Secret lacks it.
2. **The Secret's name:** With `earlierNames: true` in your server values file, the Secret has another name.
3. **The key's name:** Store it under the name that `env` gives in the `credentials` block. With `env: { var: LLM_GATEWAY_KEY }`, that name is `LLM_GATEWAY_KEY`. It takes capital letters, digits, and underscores, and the chart refuses a name that it or the server uses for something else, such as `HTTPS_PROXY`.